**I refreshed a Slack token and want to update the stored copy in my Claude Managed Agents vault. In Ruby I pass `vault.id` first, same as on create, right?**

The argument layout changes for updates. `client.beta.vaults.credentials.create` takes the vault ID positionally, but `client.beta.vaults.credentials.update` takes the credential ID in that position and expects the vault ID as the `vault_id:` keyword. Both methods are in the Ruby SDK's beta namespace. To rotate an `mcp_oauth` credential, meaning an OAuth credential for an MCP server:

```ruby
client.beta.vaults.credentials.update(
  credential.id,
  vault_id: vault.id,
  auth: {
    type: "mcp_oauth",
    access_token: "xoxp-new-...",
    expires_at: "2026-05-15T00:00:00Z",
    refresh: {refresh_token: "xoxe-1-new-..."}
  }
)
```

This `auth` hash restates the `type` and supplies the new access token, its new expiry, and the new refresh token nested under `refresh`.